### Nested `match` statements for custom tool events

Two levels of `match` organize a Python handler for Claude Managed Agents custom tools, which are tools that the client runs itself. The outer statement, `match event.type:`, picks out `"agent.custom_tool_use"` events from the session stream. The inner one, `match event.evaluated_permission:`, separates `"allow"` from `"ask"`. A third case for deny is unnecessary, since the server answers a denied call on its own. Permission policies on custom tools first shipped in `anthropic` 2.19.0.

```python
match event.type:
    case "agent.custom_tool_use":
        match event.evaluated_permission:
            case "allow":
                ...  # run the tool, send its result
            case "ask":
                ...  # get a decision, confirm, run only if approved
```